A frontend freelancer, Ibrahim, set up automatic formatting for files that Claude Code creates, then noticed that edits to existing files were left untouched. He needs one rule that covers both tools.

Pipe syntax in a hook matcher does that: it makes the hook trigger for each tool listed. Anthropic's December 11, 2025 hooks article uses it in a PostToolUse example, a hook that fires right after a tool completes successfully:

```json
{
  "hooks": {
    "PostToolUse": [
      {
        "matcher": "Write|Edit",
        "hooks": [
          {
            "type": "command",
            "command": "prettier --write \"$CLAUDE_TOOL_INPUT_FILE_PATH\""
          }
        ]
      }
    ]
  }
}
```

The matcher `"Write|Edit"` triggers for both the Write and Edit tools, and the command `prettier --write "$CLAUDE_TOOL_INPUT_FILE_PATH"` runs Prettier on any file Claude writes or edits.